**`system_actor` on an attestation event, and the timestamp looks late**

*Got an `org_security_control_attestation_updated` activity from the Compliance API Activity Feed with no user on it. Its time also seems later than I expected. Bug?*

Neither is a bug. The `actor` is a `user_actor` when a person made the change and a `system_actor` when the change was automatic, as with `action` set to `lapsed`. You are looking at an automatic one.

The meaning of `created_at` depends on the same split. For a person's change, it is the time of that change. For an automatic change, it is the time at which the change was recorded, and that can be later than the change itself. Read the timestamp on a `system_actor` activity as a recording time, not as the exact moment the attestation ended.